**Excluding non-account types in tres-erp-rule-suggestions**

tres-erp-rule-suggestions, a TRES Finance plugin skill that assigns accounts to ERP rules for crypto organizations, tells Claude to always exclude three non-account types when looking up accounts:

```
subsidiary
netsuite_class
netsuite_department
```

The reason given is that the same internal ID can exist for both an account and a non-account entity, so these types are left out of every account lookup.